**`AssumeConsole`**

`AssumeConsole` is the IAM action that lets a principal open the Claude Console for its Claude Platform on AWS organization by way of the AWS Console federation flow. Sign-in starts at the Claude Platform on AWS service page in the AWS Console. The action has no API route and does not bind to a workspace ARN, which means a statement granting it needs `Resource: "*"`.